**Q: Can I point my existing desktop automation at Claude Opus 5.6 just by editing the model name? It uses the `computer_20251124` tool.**

No. Claude Opus 5.6 accepts the `computer_toolset_20260801` toolset, but it doesn't accept your earlier computer use tool version. The same applies to a `computer_20250124` integration. Upgrade first, then switch models.

Treat the upgrade as one unit: the header removal, the new `tools` entry, the dispatch changes, the result format and the other migration steps are meant to be applied together.

If you stay on a model listed for your version, nothing is forced on you. A `computer_20251124` integration runs unchanged on, for example, Claude Opus 5, Claude Sonnet 5 or Claude Opus 4.7, still in beta and still with the `computer-use-2025-11-24` header.